`tunnel.client.extraEnv` is where a Helm install of the Claude Enterprise MCP tunnel stack sets the forward proxy's address for the tunnel client. Look there when the client's `doctor` command shows a `relay.anthropic.com` hostname with no `path` line naming the forward proxy. The fix on any install is to set the address for the tunnel client, remove any `NO_PROXY` entry matching that hostname, and apply the change. Run `doctor` again afterward.